**I know a sleep loop is crude, but waiting on a `std::condition_variable` is the proper way to wait for Zoom Windows SDK authentication, isn't it?**

No. The Zoom plugin's Windows message loop guide lists both as common mistakes. A loop like `while (!g_authenticated) { std::this_thread::sleep_for(std::chrono::seconds(1)); }` and a call like `cv.wait(lock, []{ return g_authenticated; });` share the same flaw: neither processes Windows messages, and the SDK delivers its callbacks through those messages, so the callback never fires. The correct form combines a message loop with the condition check:

```cpp
while (!g_authenticated) {
    MSG msg;
    while (PeekMessage(&msg, NULL, 0, 0, PM_REMOVE)) {
        TranslateMessage(&msg);
        DispatchMessage(&msg);
    }
    std::this_thread::sleep_for(std::chrono::milliseconds(100));
}
```